**Tracer provider registration comes before the first traced Anthropic SDK call**

A tracer provider, in OpenTelemetry terms, creates spans and passes each one to the exporter that your application configured. The Anthropic SDK uses the provider that your application registers, so the timing of that registration matters: do it before the first SDK call that you want traced. In Python, the registering statement is `trace.set_tracer_provider(provider)`, and it belongs above the request:

```python
from anthropic import Anthropic
from opentelemetry import trace
from opentelemetry.sdk.trace import TracerProvider
from opentelemetry.sdk.trace.export import ConsoleSpanExporter, SimpleSpanProcessor

provider = TracerProvider()
provider.add_span_processor(SimpleSpanProcessor(ConsoleSpanExporter()))
trace.set_tracer_provider(provider)  # register first

client = Anthropic()
client.messages.create(
    model="claude-opus-5-6",
    max_tokens=1024,
    messages=[{"role": "user", "content": "Hello, Claude"}],
)
```